**Decision guide: which saved portfolio does the review analyze?**

The risk analytics in Step 2b of the portfolio-rebalance-review skill (Anthropic's Claude for Financial Advisors plugin) read a portfolio saved on the analytics platform, such as BlackRock Advisor Center. The skill begins by listing the advisor's saved households and saved portfolios. Both lists contain saved objects only, so accounts synced from the custodian never appear. What the listing returns decides the next move.

**Exactly one current match.** Claude says which one it is using and continues. Nothing is saved, so nothing is asked.

**A saved portfolio under a different name.** It is at most a candidate and is never used without asking, whatever it holds, because another client on the same model can own the same funds.

**Several plausible candidates, or one that predates the review period.** Claude shows each by name and date and asks whether to analyze one, save a new one, or go without analytics. The question ends with this wording:

*"…, save today's holdings to your [platform] library as "[name]" (I can't delete it afterwards, and picking this is your OK to save it), or leave the analytics out of this review?"*

**Nothing saved.** Claude builds one, but only after the advisor agrees, since the plugin has no tool that deletes a saved portfolio. The request is short and states what would be saved, where, under what name, why, that it stays, and both answers including the no. Announcing that a save is coming is not asking.

A new portfolio is built as a saved household with this name:

```
"{Household Name} — Rebalance Review {YYYY-MM-DD}"
```

These entries accumulate by date because the platform is not a system of record. Names must be unique, compared trimmed and case-sensitively, so a second run on the same day gets a short distinguishing suffix.